Looking at `Effect` and `Resource` is enough to tell apart two example IAM policies for Claude Platform on AWS. An `Allow` on `"*"` that lists workspace actions, including the account-scoped `CreateWorkspace` and `ListWorkspaces`, is the provisioning automation policy for a CI/CD role. A `Deny` pointing at a single workspace ARN, which removes batch creation and file upload and relies on a companion Allow policy for any permission, is the feature lockdown for Zero Data Retention (ZDR) data.